**Question:** Which label tells me an MCP proposal is ready for the maintainers to look at it formally?

**Answer:** Look for In-Review. A Specification Enhancement Proposal (SEP), the primary mechanism for proposing major changes to the Model Context Protocol (MCP), carries the In-Review status when it is ready for formal review, and the reviewers are the Core Maintainers. Don't confuse it with Draft, which also involves review: a Draft SEP has a sponsor and is being reviewed informally. In-Review is also separate from Accepted and Rejected, which are statuses of their own, so the label describes readiness for formal review and nothing about the result.